**Create Bundle Credential call timed out. Safe to resend?**

Yes. After a timeout or a 5xx error from the Claude API's beta endpoint `POST /v1/organizations/claude_tag/bundles/{bundle_id}/credentials`, which adds a credential to a Claude Tag Bundle, you can send the same request again. If the first attempt did store the credential, the repeat comes back with HTTP 409.

Look at `error.details.error_code` in the response body, since this endpoint has two 409 codes. `credential_already_exists` means another credential of the Bundle has the same `allowed_hosts` and `path_prefixes`. `credential_host_in_use` means your `allowed_hosts` covers a host that one of the Bundle's read-only credentials also covers.